A dashboard that charts prompt length from the headline input count will overstate it for requests using the Claude API's advisor tool (beta). The executor model runs, pauses for advice from the advisor model, then runs again on a longer conversation that now contains its own earlier output. Both runs count toward the headline number, so overlapping content is added more than once. Top-level `input_tokens` is therefore a sum across executor iterations. The figures for each individual run, which cost tracking should be built on, are in `usage.iterations`.